**Worked example: a report of what one session changed in memory**

After a long run, a developer wants a list of the edits that a single Claude Managed Agents session made to its memory store. A memory store (public beta, header `agent-memory-2026-07-22`, set by the SDK) is a collection of small text files that persists across sessions and is mounted into the session's container as a directory. Every change to a file produces an immutable memory version.

The version list accepts filters, so there is no need to scan the whole store. In Python:

```python
for v in client.beta.memory_stores.memory_versions.list(
    store.id,
    session_id=session_id,
    operation="modified",
    view="full",
):
    print(v.id, v.path, v.created_by)
    print(v.content)
```

Each argument has a reason.

- `session_id` restricts the results to that session. The other available filters are `memory_id` for one file, `api_key_id` for one API key, and `created_at_gte` / `created_at_lte` for a time window.
- `operation="modified"` selects edits. That value is recorded when the agent writes to the mounted directory during a session. It is also recorded when `memories.update` changes `content`, renames the file by changing `path`, or does both, so the operation alone does not say who made the edit.
- `view="full"` is required for the last line to have anything to print. The default listing holds metadata and omits `content`.

Attribution comes from `created_by`, an actor object on each version. Its `type` is `session_actor`, `api_actor` or `user_actor`.

Results arrive in pages with the newest version at the top. A report meant to read chronologically should collect the items and reverse them.